Interactive sign-in, started with `ant auth login`, lets the `ant` CLI call the Claude API from your own machine. It runs an OAuth flow in the browser against the Claude Console. Where no local browser exists, a remote host for example, `--no-browser` makes the CLI print the authorize URL. Open that URL and paste the code you get back into the terminal. This method suits local development and scripting. CI, servers and containers are non-interactive and should use Workload Identity Federation.

```bash
ant auth login
ant auth login --no-browser
```